**Q: Hi! My company is moving onto Claude Platform on AWS and all our backend is .NET. Does Anthropic ship a C# client for that, and how far back does it go?**

Yes. The package you want is Anthropic.Aws, part of the Anthropic C# SDK. Version 0.4.0, released on 2026-05-11, added an AWS client for Claude Platform on AWS. Earlier versions of the package existed before the client did: 0.2.0 (2026-04-01) prepared the AWS package, and 0.3.0 (2026-05-05) added authentication features. So 0.4.0 is the earliest version to consider for Claude Platform on AWS. Before picking a newer one, note that 1.0.0 (2026-10-21) added support for API version 2026-10-21 and marked it as a breaking change.